`GET https://api.anthropic.com/v1/compliance/apps/chats` is List chats, a Compliance API endpoint for Claude Enterprise organizations that returns metadata and nothing more. Each entry has fields such as `id`, `name`, `created_at`, `updated_at`, `deleted_at`, `href`, `model`, `organization_uuid`, `project_id`, `user` and `tags`. Message content, attached files and inline artifacts (structured documents Claude generates inside a chat) require one follow-up call per chat ID to Get chat messages, at `GET /v1/compliance/apps/chats/{chat_id}/messages`.